**Model Context Protocol (MCP) in the Zoom plugin**

The Model Context Protocol, abbreviated MCP, is described in the Zoom plugin as a protocol that standardizes how AI systems connect to external tools and data sources. The Zoom plugin is a partner-built Claude plugin kept in the anthropics/knowledge-work-plugins GitHub repository, and its zoom-mcp skill covers the subject. According to that skill, Zoom exposes hosted MCP surfaces, and clients can both discover those surfaces and call them over MCP.